`webinar_token:read:local_recording` is a Zoom classic OAuth scope that allows an app to view a user's local recording webinar token information. Its admin form, `webinar_token:read:admin:local_recording`, allows an app to view that information for an account's users. Both are associated with the API Get a webinar's join token for local recording, per the classic scopes reference of the partner-built Zoom plugin in Anthropic's knowledge-work-plugins repository.